`error_code` can be missing from a `409` sent by `POST /v1/organizations/plugins`, the create endpoint of the Claude Enterprise Plugins API. That bare conflict has two possible causes. Another upload with the same name to the same marketplace is in progress, or the name is held by a plugin that this API does not list. Retry with backoff. Should the `409` last more than a few minutes, edit `name` in the manifest and upload under the new name.